A large set of configured MCP (Model Context Protocol) tools can crowd the context window if every tool schema is loaded at the start of a session. Claude Desktop v1.21459.0, dated 2026-07-14, gave third-party (3P) deployments a way to have Code and Cowork sessions load those schemas only as needed. It depends on the inference endpoint forwarding `anthropic-beta` request headers, and the key that enables it is `toolSearchEnabled`.